No Arca account, no API key and no fee are required to search public regulatory, clinical and scientific records with one of the plugins in the Claude marketplace. The plugin in question appears under the title Arca FDA, Trials & PubMed, and its description also calls it Arca Life Sciences. Both names refer to the same free search plugin.